**Q: We're on Claude Enterprise and handing parts of the admin setup checklist to other people. Does that leave a record, even when the person hasn't joined our org yet?**

Yes. The Compliance API feed at `GET /v1/compliance/activities` records `admin_setup_checklist_step_delegated` when a step of the Claude Enterprise admin setup checklist is delegated to a teammate. That teammate can be an existing organization member or an email address that has not joined the organization yet.

A new delegation replaces any earlier delegation of the same step, so handing the step to a second person supersedes the first assignment. When a delegation is called off, the feed records `admin_setup_checklist_step_delegation_cancelled`.